"Server certificate", in the context of MCP tunnels in Claude Enterprise, means the certificate for the tunnel stack's proxy. Who issues and renews it depends on the certificate option. The stack's setup component does both jobs under a setup token and under "your own CA", where CA stands for certificate authority. You do both jobs under "your own server certificate".